**Do I have to join back to the root span to slice Office agents compaction events by app or user?**

You don't. The `agent.compaction` span, which Office agents send to a custom OpenTelemetry collector for each conversation auto-summarization, repeats several attributes from the root `agent.query` span so that compactions can be queried independently. The duplicated attributes are `agent.surface`, `agent.vendor`, `session.id`, `office.platform`, `office.version`, `user.email` and `user.bucket`.

Two of those are conditional. `user.email` and `user.bucket` are populated only when the user signs in with a Claude account. On direct-provider deployments (Amazon Bedrock, Google Vertex AI, or a gateway) they are omitted from the span, so a per-user breakdown there means correlating `session.id` against your identity provider's logs.